**Release status of memory stores in self-hosted sandboxes**

Attaching memory stores to agent sessions that run in sandboxes you host yourself is possible on the Claude API, where the capability is in beta. It belongs to Claude Managed Agents. In this setup, a worker that you operate mounts each store under `/mnt/memory` and uploads what the agent changes. The beta header value that goes with the feature is `managed-agents-2026-04-01`.